The clinical-trial-protocol skill in Anthropic's anthropics/healthcare GitHub repository lists Python dependencies among its prerequisites and marks them as required for Step 2, the Protocol Foundation step. They are installed with one command:

```bash
pip install -r requirements.txt
```

Two packages are named: scipy >= 1.11.0, used for statistical calculations, and numpy >= 1.24.0, used for numerical operations. Their stated purpose is accurate statistical sample size calculations for clinical protocols.